The event-handling guide for the Zoom Video SDK for Web is one file of the partner-built Zoom plugin in Anthropic's knowledge-work-plugins GitHub repository. Its event reference table lists 19 client events, each with a category and a short description of when it fires. The ten categories are Session, Participant, Video, Audio, Share, Chat, Recording, Transcription, Device and Network. Audio has the most entries with four, Participant, Video and Share have three each, and the other six categories have one event apiece.